AI Fluency for pK–12 Educators is one of the courses offered on Claude Academy. The course closes with a final assessment titled Course Quiz, which a learner reaches at the end of the course. This quiz returns to material from the course, including the meaning of AI Fluency, the limits of generative AI, the 4Ds in classroom and school settings, and the protection of student data.